When an edge case makes a coding agent depart from its plan, it can be told in advance what to do: take the conservative option, write the departure down under a heading called "Deviations", and carry on with the task. The log lives in a file named implementation-notes.md. Anthropic's Thariq Shihipar offers this as his sample prompt for the implementation notes pattern in "A field guide to Claude Fable 5: Finding your unknowns," published July 6, 2026.